**Q: I got a polished Canva template back with blank white boxes where the photo and headline belong. I'm guessing a field had no value. Am I on the right track?**

You are. According to the gotchas file for the social-content-engine skill in Anthropic's small-business plugin, Canva autofill silently renders empty placeholders when a field value is missing or when the referenced `asset_id` doesn't exist. The result is a professional-looking template with blank white rectangles where the product photo and headline should be.

The file's bad example shows one cause: all `POST /autofills` calls fire right after the calendar is built, and half the designs come back with empty image placeholders because product photos weren't uploaded first.